The `cold-start-interview` skill sets up the Commercial Counsel plugin (`commercial-legal`) in Anthropic's GitHub repository anthropics/claude-for-legal. Early in setup it names four kinds of integrations the plugin can work with: CLM (contract lifecycle management) systems such as Ironclad and Agiloft, e-signature tools such as DocuSign, document storage (Google Drive, SharePoint, Box), and Slack. The skill tells the user, "You don't need all of these. Core features work with file access alone." When a feature's connector is missing, the skill says the feature falls back to a manual alternative instead of failing silently.